# Self-Test: What Breaks on `anthropic` Python SDK 1.x?

Decide whether each situation survives an upgrade from 0.x to 1.x of the `anthropic` Python SDK, then read the answer.

**1. A custom transport built from `httpx` is handed to the client.**
It breaks. Objects that cross the SDK boundary in either direction, including transports, auth flows and event hooks, must come from `httpx2`, the SDK's HTTP package on 1.x. After switching the import, add `httpx2>=2.0` to the project's dependencies.

**2. A call passes `top_k`.**
It breaks, as do `temperature` and `top_p`. Removal is the normal fix. `extra_body` is a reasonable home for the value only when the call pins an older model, visibly depends on the setting, and the upgraded code still sends API version `2023-06-01`. All three must be true.

**3. A module imports `READ_MAX_BYTES` and `BetaBase64PDFBlockParam`.**
Both names are replaced, the first by `DEFAULT_MAX_FILE_BYTES` and the second by `BetaRequestDocumentBlockParam`. Likewise `Transport`, `AsyncTransport` and `ProxiesTypes` give way to their `httpx2` names.

**4. One header name is set in `default_headers` and again, with different capitalization, in `extra_headers`.**
Only one value goes out. Names are compared without regard to case, so the later entry replaces the earlier one. If the code counted on both lines being sent, join the values with a comma into a single header.

**5. A header value is a `bytes` object.**
It raises on 1.x. Call `.decode()` on the value before passing it.